Walt administers an old internal server that nobody has upgraded in years. A teammate's cloud sessions in Claude Code on the web connect to it, and Walt knows that the machine offers only dated cryptography: DSA and the original Diffie-Hellman. He wants to know how long he can put off the upgrade.

There is a date to plan around. Claude Code 2.1.353 (December 18, 2026) deprecated connections from cloud sessions to servers that support only DSA or the original Diffie-Hellman. The notice said that these connections end on or after January 4, 2027, and that such servers should be updated by then.

The cutoff may fall on that day or later, so Walt should treat January 4, 2027 as his deadline and update the server so that it isn't limited to those methods.